**Q: I have code that creates Claude User Profiles, but I can't find how to edit or remove one. Am I missing it?**

You're probably on the wrong page, because the User Profiles documentation is split by task. SDK code for creating profiles and attributing requests is in `attribute-requests`, while update and delete code is in `manage-profiles`. Both are linked from the starting page, `https://platform.claude.com/docs/en/manage-claude/user-profiles.md`. Three other pages hang off it. `how-user-profiles-work` says who needs profiles, and `platforms` gives the rules for each cloud platform. `check-eligibility` covers which customers are eligible for zero data retention. For your task, follow the link to `manage-profiles`, and read `platforms` too if you run Claude through a cloud platform.